**Q: Product managers keep messaging me little "hey, is this okay?" questions, and I sometimes hear about launches late. Does Anthropic's Claude for Legal have anything for either problem?**

Both are covered by the `product-legal` plugin in the anthropics/claude-for-legal repository. The "Is this a problem?" Triage agent gives a fast answer to the quick Slack question by pattern-matching your calibration. You run it with:

```
/product-legal:is-this-a-problem
```

For launches, the plugin has Launch Watcher, which is a scheduled agent rather than a command you type. It watches the launch tracker for upcoming launches that need legal review. As with every Claude for Legal plugin, the output is a draft for attorney review and is not legal advice or a legal conclusion.